**I figured the `date` in a Claude Cookbooks registry entry is the day the notebook was first written. Does the `add-registry` command look that up?**

It doesn't look up when the notebook was written. The `add-registry` command in anthropics/claude-cookbooks tells Claude to fill the `date` field of a `registry.yaml` entry with today's date, meaning the day the entry is generated. The required format is YYYY-MM-DD: four-digit year, then month, then day. In the command's template entry the value appears inside single quotes:

```yaml
  date: 'YYYY-MM-DD'
```

Claude replaces the placeholder with the current date when it proposes the entry to you for review.